**I keep pasting the same long prompt into Claude Code. When did it get a way to save a prompt as my own shortcut, and how did that work?**

That feature is called custom slash commands, and Claude Code introduced it in version 0.2.31 on April 2, 2025. A slash command is a command typed with a leading `/`. With that release, Markdown files placed in `.claude/commands/` directories appeared as custom slash commands, and those commands inserted prompts into your conversation.

For your repeated prompt, the approach was to write it in a Markdown file and save that file in this directory:

```
.claude/commands/
```

The file then showed up as a slash command that put the prompt into the conversation, which replaced the pasting.